When reviewing the entries of an `availableModels` allow-list in a Claude apps gateway policy in `gateway.yaml`, an admin finds that aliases such as `sonnet` and `opus` resolve to models, while one value needs swapping out. The gateway has no model match for that value, so `opus` goes in its place. The entry to remove from the policy's `cli` block is `best`.